# Upgrade checklist: a Managed Agents project moving to Claude Code 2.1.309

This checklist is for a developer who uses Claude Code's `/claude-api` skill to write Claude API code, works in git worktrees, and last upgraded before October 22, 2026, the date version 2.1.309 was released.

- [ ] **Compare subagent team code.** The release changed the `/claude-api` skill to build Managed Agents subagent teams on `multiagent_20261001` instead of `coordinator`. Dynamic workflows are on by default in what it builds. Teams the skill produced earlier used `coordinator`, so old and new code in the same project may differ.

- [ ] **Choose a kind of tracing.** Asked to add OpenTelemetry, the skill began offering API tracing alongside SDK tracing. Expect both options to come up.

- [ ] **Review which credential manages OpenTelemetry destinations.** The skill was updated to reflect that service account keys can manage these destinations, and that Workload Identity Federation tokens can too.

- [ ] **Retest anything once called unsupported.** Version 2.1.309 also improved the skill to check the live docs before saying a feature is unsupported.

- [ ] **Note how the repository was cloned.** Creating or reusing a worktree stopped letting git fetch objects on demand. This held for ordinary clones and for partial clones (clones that leave some objects out) that have a Bash sandbox configured. A partial clone of that kind fetches the objects first.

| Repository | Worktree creation and reuse since 2.1.309 |
|---|---|
| Ordinary clone | No on-demand object fetches |
| Partial clone with a Bash sandbox configured | Objects fetched first, with no on-demand fetches |